Three workloads that run untrusted code need to stay separate in a self-hosted deployment of the Claude Managed Agents beta. If the worker used an environment service key, which is scoped to one environment's work queue, a separate workspace and environment for each trust boundary would be the option to consider. Claude Models on Google Cloud (Anthropic managed) works differently, since the worker's IAM role spans all workspaces in a project. There, the three workloads call for three separate Google Cloud projects.